**Decision guide: which MCP reference server matches the task?**

A Model Context Protocol (MCP) server gives a Large Language Model (LLM) access to tools or data. Six of the official MCP reference servers each address a distinct need, so start from what the model has to do.

**The model needs material from the web.** Choose Fetch. It retrieves web content and converts it into a form that an LLM can use efficiently.

**The model must work with files.** Choose Filesystem, which offers secure file operations with access controls that you can configure.

**The work concerns a Git repository.** Choose Git. Its tools read, search and manipulate Git repositories.

**Information has to persist.** Choose Memory, a persistent memory system that is built on a knowledge graph.

**A problem needs to be worked through in steps.** Choose Sequential Thinking, which supports dynamic, reflective problem-solving by means of thought sequences.

**The question is about clocks and zones.** Choose Time for time and timezone conversion.

Some of these are easy to mix up. Filesystem and Git can both be relevant to a software project, but Filesystem is for file operations and Git is for operations on the repository. Memory and Sequential Thinking also serve separate purposes: the first stores knowledge persistently, and the second structures problem-solving as a sequence of thoughts.

As an example of matching several needs, consider an assistant that reads a library's web page, searches a project's repository for related code, and reports a release time in a colleague's timezone. Those three steps correspond to Fetch, Git and Time, in that order.